Kwame's company runs its cloud gateway on public IPv4 space that it uses internally, and IT has already declared that block for Claude Code. In the office his `/login` succeeds. From a branch site numbered from a different range, it fails.

The setting behind this is `gatewayInternalNetworks`, a managed-only key available in Claude Code v2.1.268 or later. It makes `/login` accept a cloud gateway inside a listed block, in addition to gateways on private addresses, under two conditions. The connection must be direct. The machine's own address on that connection must also fall inside the same block as the gateway.

Kwame's laptop at the branch has an address outside that block, so the second condition isn't met. He needs to connect directly from an address within the gateway's block.